**Q: I added my repo to `git.safeDirectories` in srt's config, so the sandboxed command can write there now, can't it?**

Not because of that setting. In Anthropic Sandbox Runtime (`srt`), `git.safeDirectories` grants no write access of its own.

The option lists directories that git should treat as `safe.directory` inside the sandbox, for cases where the working tree is owned by another user. One example is the repository top level when the command runs from a subdirectory. srt injects the setting through `GIT_CONFIG_*` environment variables.